**Finding the actual error behind a retried spawn**

A ticket lands on Kwame's desk: a colleague's session started late, and the logged cause was `hook_failed`. Kwame operates a Claude Code self-hosted environment (public beta on Team and Enterprise plans), whose orchestrator runs a `spawn-runner` hook and, from Claude Code v2.1.318, passes it `CLAUDE_RUNNER_SPAWN_REASON`.

The explanation sits in the orchestrator log. Kwame searches by the session's `CLAUDE_RUNNER_SESSION_UUID` and finds the last line before this request that matches one of two patterns:

- `[runner:orchestrator] nack session=`: the spawn error that the orchestrator sent follows the `reason=` value. It can continue onto the following lines, so he reads past the match.
- `stop: handing back session=`: the orchestrator was stopping and didn't run the hook, so the hook has nothing to fix.

To see those continuation lines, he includes trailing context:

```bash
grep -A 10 '<session-uuid>' <orchestrator-log>
```